A volunteer at a chess club is building an app to broadcast the club's video lessons to a wider audience. The app needs a token for joining a meeting for streaming, and she cannot tell which permission provides it.

Zoom's classic OAuth scopes include a pair for this purpose. According to the scopes reference in the Zoom plugin for Claude, which takes its content from Zoom's developer documentation, `meeting_token:read:live_streaming` and its admin counterpart `meeting_token:read:admin:live_streaming` are both described as "View live streaming meeting token information". Each is associated with a single API, Get a meeting's join token for live streaming. That API is not in the lists for `meeting:read`, which has Get livestream details, or `meeting:write`, which has Update a livestream. She should request one of the two live streaming token scopes for the join token.